**How to run a long chat from the compaction summary alone (Python SDK)**

This recipe uses threshold compaction, a beta Claude Messages API feature that summarizes older context into a `compaction` block when input tokens reach a trigger. It takes the simpler of the two ways to continue after a compaction: relying on the summary, with no recent turns reinserted after it.

```python
client = anthropic.Anthropic()
messages: list[dict] = []

def chat(user_message: str) -> str:
    messages.append({"role": "user", "content": user_message})
    response = client.beta.messages.create(
        betas=["compact-2026-01-12"],
        model="claude-opus-5-6",
        max_tokens=16000,
        messages=messages,
        context_management={
            "edits": [
                {
                    "type": "compact_20260112",
                    "trigger": {"type": "input_tokens", "value": 100000},
                }
            ]
        },
    )
    messages.append({"role": "assistant", "content": response.content})
    return next((block.text for block in response.content if block.type == "text"), "")
```

1. Call the beta namespace, `client.beta.messages.create`, and list `compact-2026-01-12` in `betas`.
2. Add the `compact_20260112` edit under `context_management`. The `trigger` shown here sets compaction to start at 100,000 input tokens. Without a custom trigger, the default is 150,000.
3. Give `max_tokens` generous room. The same limit caps the length of the summary, so a value sized only for short chat replies also restricts the summary. This function uses 16000.
4. Append `response.content` whole. No branch for compaction is needed, since a `compaction` block, when one appears, is part of that content.
5. Return the first text block to the user, or an empty string if the response has none.

Every call to `chat()` sends the edit again, which matters because a request that contains a `compaction` block returns a 400 error without the edit.